**Q: I thought Homebrew had just one Claude Code package, so `brew uninstall --cask claude-code` should always do it, right?**

Only if the stable cask is the one you installed. Claude Code has two Homebrew casks, and you need to remove the one that is on your machine.

For the stable cask, `claude-code`:

```bash
brew uninstall --cask claude-code
```

For the latest cask, `claude-code@latest`:

```bash
brew uninstall --cask claude-code@latest
```

Someone who installed the latest cask needs the second command, with the `@latest` suffix. If the `claude` command still runs after the cask is gone, you likely have a second installation of Claude Code or a shell alias left by an older installer. Removing settings and cached data in `~/.claude` is a separate step.